**How do I turn Claude's batch moderation reply into a Python dict?**

Take the first text block from the response's content and load its text as JSON. With the Python SDK, where `response` is the object returned by `client.messages.create`:

```python
import json

text_block = next(block for block in response.content if block.type == "text")
assessment = json.loads(text_block.text)
```

The `next(...)` expression walks through `response.content` and stops at the first block whose `type` is `"text"`. Its `text` attribute holds the reply string. This depends on the reply being plain JSON, so the moderation prompt should tell Claude to respond with only a JSON object and to leave out markdown formatting and code fences. If you requested a top-level `violations` list, you can then iterate over `assessment["violations"]`.